"When can we start talking to them?" a business development manager asks, waiting on a confidentiality agreement before a first technical meeting. Step 6 (Routing Suggestion) of the `/triage-nda` skill, part of the Legal plugin in Anthropic's knowledge-work-plugins repository, ties the answer to how the non-disclosure agreement (NDA) was classified.

A GREEN NDA is approved and routed for signature per delegation of authority, typically the same day. A YELLOW one is sent to a designated reviewer with the specific issues flagged, which typically takes 1-2 business days. RED means engaging counsel for a full review and preparing a counterproposal or standard form, typically 3-5 business days.

These are typical timelines. If the manager's agreement comes back YELLOW, the meeting is best planned around a review of one or two business days.